An open-source maintainer once started a cloud review of a pull request, waited for the session to begin, and only then saw it fail because her linked GitHub account couldn't reach the repository. Claude Code 2.1.248 moved that failure earlier. `/ultrareview <PR#>` now checks before launch that the GitHub account connected to her Claude account can access the repository, and it explains how to fix the problem instead of failing after the cloud session starts.

```
/ultrareview 412
```

The same release added a related early notice. `/web-setup` warns when the GitHub CLI token lacks the `workflow` scope. The warning exists because pushes to very large repositories can be rejected without that scope, so she learns about the gap during setup.